Before a Monday meeting, a studio producer wants one overview with a project's details, its people and its labels. Olu is writing the Claude Code plugin command and asks whether the three lookups must run one after another.

They need not, because none of them depends on another's result. In Anthropic's plugin-dev toolkit, the mcp-integration skill's tool-usage guide says MCP (Model Context Protocol) tools that don't depend on each other should be called in parallel, and it says Claude handles this automatically. The command waits for every call to complete and then combines the results.

```markdown
Steps:
1. Make parallel calls (Claude handles this automatically):
   - mcp__plugin_api_server__get_project
   - mcp__plugin_api_server__get_users
   - mcp__plugin_api_server__get_tags
2. Wait for all to complete
3. Combine results
```

The condition is independence between the tools. Olu's three lookups meet it.